Kofi joined a company on an Enterprise plan this week. A teammate sent him the address of the ticketing server everyone uses with Claude, and he isn't sure whether he has to set it up himself or only log in.

On Team and Enterprise plans, an Owner can add connectors (MCP servers on claude.ai) for the organization, and members connect them. When Kofi runs `claude mcp add --web` with a name and that address, Claude Code compares the address with the organization's connectors and the connector directory.

If the organization has already added a connector there, he signs in on the page that opens or connects it at claude.ai/customize/connectors. He then lets the command finish, runs `/reload-plugins` or starts a new session, and checks `/mcp`. On these plans the command needs a claude.ai login and Claude Code v2.1.332 or later.